An engineering manager at a logistics software firm is planning training for his team. He has heard that carefully wording instructions to a model is being overtaken by a newer discipline, and he asks whether the older skill still deserves a place. Anthropic's article "Best practices for prompt engineering for 2026," published November 10, 2025, addresses how the two relate.

The article calls prompt engineering, the craft of structuring instructions to get better outputs from AI models, the essential building block of context engineering, which it describes as an increasingly important part of working with large language models (LLMs). It also says that for Claude 5 generation models prompting is converging with context engineering, and it summarizes the shift as "less scaffolding, more curation." By that account the manager has reason to keep prompting in the curriculum, taught as the foundation of context engineering.